Which Claude models can write up to 300k tokens of output? Five Opus versions can (Claude Opus 4.6, Claude Opus 4.7, Claude Opus 4.8, Claude Opus 5 and Claude Opus 5.5), along with three Sonnet versions (Claude Sonnet 4.6, Claude Sonnet 5 and Claude Sonnet 5.5) and Claude Haiku 5.5. The conditions are the same for all nine: the work goes through the Message Batches API, and it carries the beta header named `output-300k-2026-03-24`.